**The `delete` endpoint in Claude Managed Agents**

`delete` is the endpoint that removes a Claude Managed Agents record entirely. It is separate from archive, and most resources expose it, though not necessarily every one. Archive, by contrast, marks a session, environment or agent as finished while keeping its record, configuration and event history. At the end of a run, archive is almost always the right choice, and `delete` is for the case where you want the record itself removed.